Claude Tag, which is Claude working in a team's Slack channels on a Team or Enterprise plan, can take on standing work as well as one-off requests. Once the team hands it such work, Claude Tag runs it on its own. A Monday-morning routine, for example, posts its report before anyone on the team has opened Slack.